**Account migration activity types in the Compliance API**

`account_migration_started`, `account_migration_completed` and `account_migration_failed` are three activity types in the Claude Compliance API's `GET /v1/compliance/activities` feed. Together they cover the migration of a personal Claude account into an organization. The first means the account's data, including conversations, projects and files, is being moved from the member's personal account into the organization. The second means the migration finished and the migrated data is now part of the organization. The third means the migration did not complete.